Nadia's Model Context Protocol (MCP) server has worked out which values match what a user typed, and now she must send them back. Her prototype returned a naked array of strings, and she wants the correct envelope around it.

When a server answers a `completion/complete` request successfully, the message type is `CompleteResultResponse`. MCP schema version 2026-07-28 requires three fields on it: `jsonrpc` with the value `"2.0"`, an `id` of type `RequestId`, and `result`, which is a `CompleteResult`.

```json
{
  "jsonrpc": "2.0",
  "id": "completion-example",
  "result": {
    "resultType": "complete",
    "completion": { "values": ["flask"] }
  }
}
```

Her array moves into `result.completion.values`, which must not exceed 100 items. Servers implementing this protocol version must include `resultType`. This type covers success only; a response that indicates an error is a `JSONRPCErrorResponse`.